**Looking up a plugin's shares (Anthropic TypeScript SDK, beta)**

For a given organization plugin, the shares are available from the `/shares` path beneath it, with GET /v1/organizations/plugins/{plugin_id}/shares. A TypeScript program using the Anthropic SDK receives them as a `BetaPluginSharesPageCursor`. The plugin ID fills the first argument, and the beta call is `list` on the nested resource `client.beta.organization.plugins.shares`.

```ts
const shares = await client.beta.organization.plugins.shares.list(pluginID, { ...params });
```